An event that arrives while a client is still fetching past events could be missed if the live feed opened afterwards. The TypeScript reference custom tool loop for Claude Managed Agents (beta) therefore orders each connection this way, with `sessions` standing for `client.withOptions({ maxRetries: 10 }).beta.sessions`:

1. Open `sessions.events.stream(session.id)`.
2. Stop if `sessions.retrieve(session.id)` reports status `"terminated"`.
3. Clear `seen`, `calls` and `states`, and set `done = false`.
4. Pass each event of `sessions.events.list(session.id)` to the handler `track`.
5. Call `updateTasks()`, which starts and aborts work, once.
6. Read the stream.